Claude Code users who hear that a phone-to-computer feature was retired may wonder whether they lose anything. The retired feature is Dispatch, a limited beta in Claude Cowork, which stops accepting messages and disappears from Claude Desktop and the web once it turns off. That change leaves Claude Code's Remote Control untouched.